The pre-merge check at a game developer has been green for weeks, even on a branch where someone deleted the plugin collection's `marketplace.json`. The step passes whenever the upload returns status 200.

That test reads the wrong signal. Validate Plugin Marketplace Archive (`POST /v1/organizations/plugin_marketplaces/validate_archive`), the Plugins API endpoint behind the step, reports an unreadable marketplace instead of refusing it, so a 200 response can carry `"valid": false`. The verdict is in the `valid` field, and the pipeline should fail when it is false.

`valid` is true when `marketplace.json` is well-formed and no plugin would be skipped in a synchronization into claude.ai. Warnings never make it false, so a team that cares about them checks `plugin_warnings` separately. The endpoint is available to Claude Enterprise organizations only, not to Claude Platform (Claude Console) organizations or those with HIPAA readiness enabled.